**Q: In Claude Commerce Agents I'm seeing `cache_read_input_tokens` at zero on turn two. That means my prompt prefix changed, right?**

Right. In the anthropics/commerce-agents repository, a zero on a second turn means the prefix changed, and that number is the way to confirm that prompt caching is working. You can read `cache_read_input_tokens` in two places. One is the `turn_complete` event, which `stream_turn` emits on the Messages API runtime alongside events such as `text_delta` and `tool_call`. The other is the line that each model call logs on its runtime's logger. Either way, look at the second turn of a conversation when you run the check.